# Claude Code: what it is and how work is divided

Claude Code is Anthropic's coding product, available for macOS, Linux and Windows. A user hands it a piece of software work, which can be as small as a bug fix or a test, or as large as a migration that takes several days. The user sets the permissions that Claude Code works under, and steers and reviews the work from the desktop, the terminal, an IDE (integrated development environment, or code editor), Slack or the web.

The product takes on more than writing code. According to Anthropic's product page, Claude Code builds the plan for a task, asks clarifying questions, and handles work that runs for hours or days. The person who delegated the task therefore has three standing jobs: deciding what Claude Code is permitted to do, answering its questions, and reviewing what it produces.

Code onboarding, meaning getting familiar with an unfamiliar codebase, is one of the uses that Anthropic names. Anthropic says Claude Code maps and explains large codebases in a few seconds. The method is agentic search, in which Claude Code looks through the project itself to understand its structure and dependencies, so the user does not have to select context files manually.

The product page illustrates onboarding with the prompt "I'm new to this codebase. Can you explain it to me?" asked about Excalidraw, an open-source virtual whiteboard application. The answer shown there is an overview organized under purpose, architecture, key features and technology stack.